To have a shared system prompt already cached when the first Claude Opus 5.6 request arrives, a Python app can copy its production call and change little: request zero tokens, mark the system block for caching, and supply a filler user message.

```python
client.messages.create(
    model="claude-opus-5-6",
    max_tokens=0,
    # must equal the values used by real traffic
    thinking={"type": "adaptive"},
    output_config={"effort": "high"},
    system=[{"type": "text", "text": SYSTEM_PROMPT,
             "cache_control": {"type": "ephemeral"}}],
    messages=[{"role": "user", "content": "warmup"}],
)
```

The thinking mode and effort level shown are samples, and they need to mirror the app's actual requests. This Python SDK call is a Claude prompt cache pre-warm.